Imagine a custom inventory lookup tool that the model should call on its own for single questions, but that a script in the code execution sandbox should also be able to call. The Claude API supports both routes on one tool, provided the sandbox is `code_execution_20260120` or a later version and this user-defined tool doesn't use `strict: true`. The sandbox route is programmatic tool calling, and it opens when the tool's `allowed_callers` includes the caller value `"code_execution_20260120"`:

```json
"allowed_callers": ["code_execution_20260120", "direct"]
```

Keeping `"direct"` in the list preserves calls made by the model in `tool_use` blocks.